**What opening the claude.ai user menu shares**

A person's name, email address, account ID, role, and organization memberships are among the details that can reach Anthropic's support vendor without any support message being written. In an Enterprise Admin Console deployment of Claude Desktop, the trigger is simple: the person opens the user menu on claude.ai. At that moment the page loads a script from the vendor, and the details travel through it. That script is the vendor's chat script.